**Our area moves so quickly that nobody on the team knows what shifted since last week. Is there a Claude template we could start from, and what identifier should I look for?**

Look at Field monitor, one of the Claude Managed Agents quickstarts. It is meant for a team that wants to keep up with a fast-moving technical field. You give it a topic, it scans software blogs for that topic, and it produces a weekly what-changed brief.

The identifier is `field-monitor`, and it appears in two places. It is the quickstart's console key, and the agent definition repeats it in its metadata:

```yaml
metadata:
  template: field-monitor
```

The agent's display name is written differently, as `name: Field monitor`, with a capital letter and a space.